The terms for the Claude Cowork EDR integration, a beta on Claude Desktop for Team and Enterprise plans, make the organization responsible for the endpoint detection and response (EDR) software it runs in the local Cowork virtual machine. That includes testing the software before deployment and again after any update to Claude or to the EDR software. Anthropic is not responsible for claims arising from a failure to test. Claims that arise from the EDR software are the organization's responsibility, as described in its agreement with Anthropic.